**Q: I maintain a gateway with a hand-written table of model limits, and I'm tired of copying numbers off web pages. Can my code look up what Claude Haiku 5.5 supports?**

It can. The Models API lets you query the limits and capabilities of Claude Haiku 5.5 programmatically, so your gateway can get that information from the API instead of from a table you edit by hand. The model's ID on the Claude API is `claude-haiku-5-5`.

For reference, the published specifications of Haiku 5.5 include a 1M token context window and a 128K token maximum output on the synchronous Messages API. It takes text and images as input and produces text.